Connecting an external resource so that its content syncs into Claude chats creates a chat-scoped sync source, and the Claude Compliance API activity feed logs that connection. The entry gives the source's tagged ID in `claude_chat_sync_source_id` and the backing service in `provider`. It may also include `resource_descriptor`, which can be missing or null, so code that reads the feed should handle both cases. These entries have the type `claude_chat_sync_source_created` and can be requested on their own:

```
GET /v1/compliance/activities?activity_types[]=claude_chat_sync_source_created
```